**We run 17 Agent Skills per request, comfortably under the Claude API's cap. So the count can't be why Claude sometimes picks the wrong one, can it?**

It can. The maximum of 20 Skills per API request is the hard ceiling, but recall accuracy, meaning how reliably Claude selects the relevant Skill, is a separate practical constraint. Each loaded Skill contributes its metadata, the name and description, to the system prompt, and those entries compete for attention. When too many are active together, Claude might not select the right Skill, or it might miss a relevant one altogether. Staying within 20 therefore doesn't guarantee reliable selection. Measure recall with your evaluation suite to see whether 17 is more than your set handles well.